Meera writes a newsletter reviewing assistant add-ons. Before recommending a food delivery connection for Claude, she wants to know precisely which actions it exposes, by name.

Zomato's page in the Claude marketplace answers that. The Zomato MCP server, which brings Zomato's online food ordering and delivery service into Claude, lists 11 tools:

```
create_cart
checkout_cart
get_saved_addresses_for_user
get_restaurant_menu_by_categories
get_menu_items_listing
get_order_history
get_order_tracking_info
get_cart_offers
get_restaurants_for_keyword
bind_user_number
bind_user_number_verify_code
```

Counting by name, seven of the eleven begin with `get_`, two begin with `bind_user_number`, and the remaining two are `create_cart` and `checkout_cart`. Meera can set this list beside the listing's claims, which are that users can find nearby restaurants, browse menus, build a cart, place orders, track deliveries in real time and pay securely with QR codes in one conversation.